Dana runs a three-person consultancy and configured Claude Desktop on her own laptop without any device management. When she connects to a client project server over SSH, a warning about shell commands refers to a sandbox `set in Setup`, while the examples a colleague sent her speak of "your organization's sandbox".

The two wordings belong to the same set of messages. In an SSH remote session, Claude Desktop 2.26454.0 or later asks Claude Code on the host whether the configured sandbox is turned on and running, and it shows a status message for problems such as a sandbox that couldn't start. On a device that uses Claude Desktop's local configuration file, those messages can name the sandbox `set in Setup` instead. Dana can match the rest of the text to the usual causes (`cannot_start`, `unsupported` or `overridden`) and apply the fix for that cause.